`scope` is the field of a spend limit that states what the limit applies to. It is a tagged union on `type`: the `type` value selects the variant, and each variant carries the identifier for its scope. The field is part of every spend limit returned by the beta Claude API endpoint `GET /v1/organizations/spend_limits`. A user-scoped limit looks like this:

```json
{
  "scope": {
    "type": "user",
    "user_id": "user_01WxYzAbCdEfGhJkMnPqRsTu"
  }
}
```